Organization-scoped API keys, meaning personal keys or service account keys scoped to the organization, come with an extra step in the Anthropic C# SDK. Claude API requests made with such a key set the workspace ID in the `anthropic-workspace-id` request header. The SDK offers a per-request option for selecting the workspace, so the choice can be made on an individual call.